During a large refactor, Omar has Claude hand long jobs to helpers that keep working out of sight. He has taken to setting a kitchen timer and typing "see how they're doing" each time it rings.

Claude Code v2.1.283 or later can send those nudges for him. The helpers are background subagents, and the environment variable `CLAUDE_CODE_WORKER_CHECKIN_SCHEDULE` sets how long Claude Code waits before each reminder to Claude to check on the ones still running. It applies when `CLAUDE_AUTO_BACKGROUND_TASKS` is set to `1`, so Omar sets both:

```bash
export CLAUDE_AUTO_BACKGROUND_TASKS=1
export CLAUDE_CODE_WORKER_CHECKIN_SCHEDULE=600
claude
```

Waits are given in whole seconds and the last value repeats, so `600` produces a reminder every ten minutes. There is no built-in schedule to fall back on: when the variable is unset, Claude Code sends no reminders at all.